# Code review: finishing the egress policy for a running MCP tunnel stack on Helm

**Context.** The pull request edits `values.yaml` for a running Claude Enterprise MCP tunnel stack. Earlier, the team added its HTTP forward proxy under `mcpServers` in the chart's egress policy, the policy that limits the pods' outbound connections. This request is the follow-up that such a stack needs: the second change, which removes the pods' direct route to Anthropic.

**Proposed edit.** The author emptied `networkPolicy.egress.mcpServers` and left `networkPolicy.egress.anthropic` untouched.

**Comment 1: too much was deleted.** Only the forward proxy's entry in `networkPolicy.egress.mcpServers` is temporary. Please take out that one entry and restore everything else in the list.

**Comment 2: the Anthropic rule still isn't redirected.** `networkPolicy.egress.anthropic` has to receive the forward proxy's IP ranges and its port. That edit is what points the Anthropic rule at the forward proxy.

**Comment 3: follow the sequence.** The procedure runs in this order:

1. Give `networkPolicy.egress.anthropic` the forward proxy's IP ranges and port.
2. Remove the forward proxy, and nothing more, from `networkPolicy.egress.mcpServers`.
3. Apply the change to the running tunnel stack.

**Comment 4: attach evidence before applying.** Please include the output of this command for each gateway pod, with the pod's name in place of `<pod>`:

```bash
kubectl -n mcp-tunnel exec <pod> -c tunnel-client -- \
  /tunnel-client doctor --config /etc/tunnel-client/config/tunnel-client-config.yaml
```

It shows how the tunnel client reaches Anthropic. Each of the two `relay.anthropic.com` hostnames needs a `path` line naming the forward proxy and an `auth` line beginning with `OK`.

**Status:** changes requested.